**Checklist: Repairing the Measurement Before Comparing Variants**

Use this list when a stalled `/claude-api hillclimb` run on a Claude-powered app shows that some failures come from the eval and not from the app. A *variant* is the version produced by one round, the *baseline* is the starting version, the *harness* runs the cases, and the *grader* scores the outputs.

**Harness / infra failures**

- [ ] Identify cases that errored before the model returned a scorable output. Auth failures, timeouts, rate limits and environment setup problems all qualify.
- [ ] Drop those errored cases from the denominator for as long as the harness remains unfixed.
- [ ] Read the transcripts of zero-scored cases. Some harnesses score an infrastructure failure rather than erroring it, and markers such as retries exhausted, stall ceilings or empty outputs move a zero into this bucket.
- [ ] Choose the handling rule for these scored-in zeros before any score comparison.
- [ ] Fix the harness.

**Grader disagreement failures**

- [ ] Flag outputs that look correct to you but were marked wrong, and cases where the prompt and the rubric ask for different things.
- [ ] Fix the grader.
- [ ] Re-grade all variants, not only the latest, in place and from stored outputs.
- [ ] Before the old grades are overwritten, compare the two sets: how many cases moved, and did the ranking of variants change?

**Acting on the comparison**

| Result after re-grading | Next step |
|---|---|
| Previous best is still best, and its lead over baseline held | Keep iterating |
| Ranking flipped, or the lead collapsed to noise | Earlier rounds followed the wrong signal; show the before/after table and propose a restart from baseline |